**Q: New to this. In the canva-creator boutique example, can the owner tweak a caption before anything gets scheduled?**

Yes. In Stage 3 of the canva-creator skill's worked example, which is part of Anthropic's small-business plugin, Claude drafts a separate caption for each social post, written in the voice that the brief set: warm, conversational, with light humor and no corporate copy. The Jun 2 Instagram caption opens, "Finally, a dress you can wear to the farmer's market *and* to dinner." The owner then approves the captions or requests edits. Here the owner approves with one change, asking that the Jun 4 Facebook caption end with the price, "USD 88, link below." Claude updates the caption, and HubSpot staging follows in Stage 4.